Claude for Excel featured in two customer quotes about modeling in Anthropic's announcement of Claude for Microsoft 365. One customer, speaking of investment professionals, said analysts were using it “to build and update coverage models, separate signal from noise, and pressure-test their work.” Another said Claude in Excel allows teams to build an initial version of complex models faster, so they can focus on refining the model, pressure testing inputs and assumptions, and exploring more scenarios and trade-offs.